**The gap in a Docker Compose redeploy of a Claude Enterprise MCP tunnel**

The gap is the period in a standard Docker Compose redeploy when a Claude Enterprise MCP tunnel host takes no new requests. It lasts until the open calls end and the new tunnel client connects. The standard steps, which stop the tunnel client and recreate it together with the proxy, have this gap. A separate no-gap procedure avoids it by starting a second Compose project from the same directory before the first is stopped, provided its conditions hold.